Six areas of intellectual property work are on offer when a new user describes their practice, and any number of them can be chosen. Design covers design patents and trade dress; open source covers compliance, licensing and policy; trade secrets cover protection programs, misappropriation and employee exit. Copyright spans clearance, licensing, DMCA and enforcement, trademarks span clearance, prosecution, enforcement and brand protection, and patents span prosecution, litigation and licensing. This select-all-that-apply list is the practice-mix question asked by the cold-start-interview skill in Anthropic's ip-legal plugin, part of the claude-for-legal repository.